**Q: I've run Elasticsearch for years and want Claude to set up ML jobs that flag unusual behavior on one of our data streams. Which part of the Elastic plugin does that?**

Use the `elasticsearch-anomaly-detection` skill in the Elastic plugin for Claude. It creates and manages Elastic ML anomaly detection jobs, and it does so via the API. The skill is intended for three situations: setting up jobs on an index or a data stream, configuring jobs and datafeeds, and opening, starting or stopping them. Your data stream case matches the first of these. Questions about what the resulting scores mean go to a separate skill in the plugin, `elasticsearch-anomaly-detection-explainer`.